A web designer building a site for a small advisory firm receives homepage copy that calls the firm "the region's leading adviser, vetted by the SEC" and praises a few past stock calls as its best ever. She wonders which phrases may draw objections.

The SEC compliance checklist in Anthropic's Claude for Financial Advisors plugin, dated as a July 2026 snapshot, flags several of them for rework. "Best," "top," "#1" and "leading" are flagged when they come without substantiation and a source. Superlatives about past picks are flagged when the fair-and-balanced context is missing.

The checklist also flags "Approved/vetted by the SEC," along with any use of "RIA" (registered investment adviser) as a credential that implies endorsement. In her copy, "leading" needs support and a source, and the SEC phrase needs rework.